How many models should the benchmark cover? A translation agency asks this while testing which Claude model writes the best running summary of a long terminology discussion with a client. It runs on Claude Models on Google Cloud (Google managed).

The summaries come from on-demand compaction, a Messages API beta in which `"compaction": {"type": "summarize"}` plus the `compact-2026-09-04` beta header returns a summary block. Both Google Cloud offerings (Anthropic managed and Google managed) and Microsoft Foundry (hosted on Anthropic) list the same 17 models:

| Family | Count | Models |
| --- | --- | --- |
| Claude Fable | 3 | 5.2, 5.1, 5 |
| Claude Mythos | 3 | 5.2, 5.1, 5 |
| Claude Opus | 6 | 5.6, 5.5, 5, 4.8, 4.7, 4.6 |
| Claude Sonnet | 4 | 5.6, 5.5, 5, 4.6 |
| Claude Haiku | 1 | 5.5 |

Opus is the largest group, and Claude Haiku 5.5 is the only Haiku entry.